**I just opened the pull request for our MCP group charter and I'm new to how this project runs. Who actually looks at it?**

A Core Maintainer of the Model Context Protocol (MCP) project reviews it. The review follows the requirements outlined in "Amending or retiring a group", and it applies whether the charter is for a working group or for an interest group.

While you wait, check that the submission is complete. The group must already be sponsored under "Forming a group". The pull request should add the charter file, a navigation entry under Working Groups or Interest Groups in `docs/docs.json`, and a line under "Current groups".